# Worked example: running a research team and watching it delegate

This example uses Managed Agents (beta) through the Python SDK. `orchestrator` is an existing agent on `claude-fable-5-1` that delegates web reading to workers on `claude-sonnet-5-5`. `QUESTION` asks for the entrance fee and reservation requirement of the ten largest national parks in the contiguous United States, each verified on nps.gov. That is a coverage question: twenty facts that each need checking against an authoritative page. The pattern does best here because the reading is mandatory. For discovery questions, where one answer hides in a large search space as in BrowseComp, the gap narrows.

```python
BETAS = ["managed-agents-2026-04-01"]

env = client.beta.environments.create(
    name="research-fanout",
    config={"type": "anthropic_cloud", "networking": {"type": "unrestricted"}},
)
session = client.beta.sessions.create(
    agent=orchestrator.id,
    environment_id=env.id,
    budget={"type": "limit", "max_list_cost": {"currency": "USD", "amount": "1000"}},
    betas=BETAS,
)
client.beta.sessions.events.send(
    session.id,
    betas=BETAS,
    events=[{"type": "user.message", "content": [{"type": "text", "text": QUESTION}]}],
)

def text_of(content):
    return "".join(b.text for b in content or [] if b.type == "text")

final_answer = ""
with client.beta.sessions.events.stream(session.id, betas=BETAS) as stream:
    for ev in stream:
        match ev.type:
            case "agent.message":
                if text := text_of(ev.content).strip():
                    final_answer = text
            case "session.thread_created":
                print(f"[spawn] {ev.agent_name} ({ev.session_thread_id})")
            case "agent.thread_message_sent":
                print(f"[delegate -> {ev.to_agent_name}]")
            case "agent.thread_message_received":
                print(f"[report <- {ev.from_agent_name}]")
            case "session.status_idle":
                break
print(final_answer)
```

Three calls set up the run: an environment, a session that ties the orchestrator to it, and a `user.message` event carrying the question. The budget amount is a string in cents, so `"1000"` caps list cost at $10.

The stream opened on the session is the orchestrator's primary thread, a condensed view of the entire run. Workers appear in it as delegation traffic. A spawn produces `session.thread_created`, a handed-over sub-question produces `agent.thread_message_sent`, and returning findings produce `agent.thread_message_received`. The loop overwrites `final_answer` with each non-empty `agent.message`, so the latest text remains when `session.status_idle` ends it.